**Q: Does the zero-output cache refresh trick work on the small model too, or only on Opus? I'm on Claude Haiku 5.5.**

It worked on Claude Haiku 5.5. On October 20, 2026, Anthropic tested Messages API requests with `max_tokens: 0` on Claude Fable 5.1, Claude Opus 5.5, Claude Sonnet 5.5, and Claude Haiku 5.5, three times per model, using a 10,000-token system prompt and the 5-minute prompt cache.

Sent 4 minutes after the cache write, the request produced no output, read the entire entry, and wrote nothing. A later request, 8 minutes after the write, could still read all of it. When the `max_tokens: 0` request was omitted, the 8-minute request read nothing and rewrote the prefix in all 12 trials.